No GitHub token goes into the agent definition when you connect a Claude Managed Agents (beta) agent to GitHub MCP; what the definition holds is the server's address. Two arguments to the Python SDK's `client.beta.agents.create` do the work. One declares a `url`-type server named `github`, and the other exposes it to the agent through a matching `mcp_server_name`. Those arguments are `mcp_servers` and an `mcp_toolset` item in `tools`.

```python
agent = client.beta.agents.create(
    name="PR Author",
    model="claude-opus-5-6",
    system="You open pull requests on GitHub.",
    mcp_servers=[
        {"type": "url", "name": "github", "url": "https://api.githubcopilot.com/mcp/"},
    ],
    tools=[{"type": "mcp_toolset", "mcp_server_name": "github"}],
)
```